Counting characters in the agent's replies is how a C# recruiting tool estimates token consumption per candidate search. The developer wants real token counts instead of estimates, along with how long each call to the model took.

Span events in Claude Managed Agents (beta, header `managed-agents-2026-04-01`) fit this job. They are observability markers that wrap activity for timing and usage tracking. Two of them bracket a model inference call. `span.model_request_start` says the call has started. `span.model_request_end` says it has completed and includes `model_usage` with token counts.

The C# and Go name for that field is `ModelUsage`, and Java and PHP use `modelUsage`. The tool can note the start event, read the token counts from the end event, and store one row per model call in place of its character-based guess.